Only one of the three retention arrangements calls for an eligibility check before traffic shifts to Claude Opus 5.6, which requires 30-day data retention unless an organization qualifies for zero data retention (ZDR). Standard data retention needs no action. Enterprise Frontier Safeguards ZDR already allows use of the model. The remaining case covers any other ZDR arrangement, where some organizations can't use the model and some must first get approval or accept terms. That third category is Legacy ZDR.